The promotion policy is Step 3 in Anthropic's guide "How to prepare for AI-driven code modernization projects." It is a tiered review path, written down and agreed in advance, that sets the depth of human review for a change so the modernization can finish on an acceptable timeline. The guide's reasoning is that agents will produce changes far faster than any human team can review them diff by diff. It advises working out the policy with the reviewers and fitting it into the organization's existing change-management process wherever possible.